**Now that our Enterprise Frontier Safeguards bucket is up, I'd like to tidy the bucket policy and adjust a role or two. Any risk?**

Yes: Anthropic's checks fail if they find such a change. With customer-owned storage on Amazon S3 in the Enterprise Frontier Safeguards beta, four things have to stay as they were once the bucket and roles are created: the bucket itself, its bucket policy, the policy on its KMS key, and the IAM roles that give Anthropic access. A single exception exists, which is setting `ReviewExpiryDays`. Edits to the bucket policy or to a role fall outside that exception, so leave both alone.